The security review for a vending-machine operator's restocking agent has two lines left to fill in: "How is it isolated?" and "How do we turn it off?" The developer writes "own workspace" and "revoke access." The agent runs on Claude Managed Agents (beta) through Claude Models on Google Cloud (Anthropic managed), where Google Cloud IAM controls access, and both answers are wrong there.

A workspace does not confine an IAM role. The role applies to every workspace in the Google Cloud project, so workloads and vaults (credential stores) with different trust levels need separate projects.

Revoking Google Cloud access stops neither a running session nor a scheduled deployment. To stop the session, send a `user.interrupt` event by itself. For a scheduled agent, also pause the deployment so that no new scheduled run starts, or archive it to end the schedule permanently.